`thinking.type` and `budget_tokens` are thinking settings on the Claude API, and together with the effort level they form part of the prompt. Changing either of the two between requests causes a prompt cache miss for messages. Tools and the system prompt can miss as well, depending on the model. The safe planning assumption is that any change to the thinking type, the budget or the top-level effort invalidates the entire cache.